A dental-supply wholesaler's developer has been handed a one-line ticket: "agree to the beta terms, five minutes." The beta is meant for a single new workspace behind an internal catalog-cleanup tool on Claude Platform on AWS, so she assumes that nothing else is affected.

The beta is Enterprise Frontier Safeguards (EFS), and accepting its terms changes more than the workspaces planned for it. She should review three main changes before clicking **Accept terms**:

1. Access Transparency, which records Anthropic personnel access to the data it covers, can't be turned off once it's on. On this platform it starts per workspace, when EFS is turned on or a customer-managed key is attached.
2. The Compliance API turns on for the organization and starts recording activity.
3. Anthropic can copy data to storage: workspaces configured to retain data may keep copies of API requests and responses.